`ant auth status` verifies a Claude Models on Google Cloud (Anthropic managed) setup of the Claude Platform `ant` CLI: the Google Cloud settings are in use when its `Google Cloud` row carries `(active)`. If you configured the project ID and workspace ID through `--google-cloud-project` and `--google-cloud-workspace-id`, repeat those flags on the status command. A row without the mark can mean that another setting took precedence. The candidates are an API key, an authentication token, a configuration profile, and Anthropic's federation variables.